**Fallbacks in a Claude Opus 5.6 migration**

A fallback is the second half of a checklist item that tells developers to plan for refusals when they adopt Claude Opus 5.6. The item has no starting-model condition, so it covers Messages API projects coming from Claude Opus 5.5 just as much as those coming from Claude Opus 4.1 or Claude Sonnet 5.6. Teams moving from Claude Sonnet 5.5 or Claude Sonnet 5.6 should also replace any Sonnet model that they currently name as a fallback.